# Lecture notes: three settings that shape a computer use loop

A computer use agent repeats one cycle: Claude requests desktop actions through the Claude API, the application runs them, and the results go back. Three settings govern that cycle, and they do not all apply to the same tool version.

**1. Actions per turn (`computer_toolset_20260801`).** The toolset often yields a batch, meaning several `tool_use` blocks in one turn. Some loops can execute just a single action before calling the API again. For those, `tool_choice` should include `disable_parallel_tool_use` with the value `true`, and each turn then holds at most one member call.

**2. Prompt caching (`computer_toolset_20260801`).** A breakpoint at the toolset definition is set with `cache_control` on the toolset entry, the only position allowed within the definition. Breakpoints inside a batch follow a separate rule. Suppose a batch has three calls and the first `tool_result` is marked. The breakpoint takes effect at the end of the batch, exactly as it would if any other `tool_use` or `tool_result` block in it had been marked.

**3. Effort (`computer_20251124`).** Anthropic's internal benchmarking covers this earlier tool version, which requires a beta header, and suggests different values per model:

| Model | Default `effort` | Cheaper option |
| --- | --- | --- |
| Claude Opus 4.7 | `high` | `low`, for high-throughput or cost-sensitive work |
| Claude Sonnet 4.6, Claude Opus 4.6 | `medium`, the best accuracy-to-cost ratio | `low`, for cost-sensitive loops |

Two results for Claude Sonnet 4.6 and Claude Opus 4.6 deserve attention. `max` should be avoided, because it costs more tokens while UI accuracy does not improve. Disabling thinking spends more output tokens than `low` does, because `low` makes fewer mistakes and so retries less.